A smart-home assistant on `claude-opus-5-6` switches lights and reads thermostats, all within a second. Its developer wants each tool reply to state plainly whether the action worked, and wonders if that forces the whole background-job setup onto the app.

It doesn't. On the Claude Messages API, the first `tool_result` of any tool the application runs can carry `status: "completed"` or `status: "failed"`. Such a call ends immediately and has no need for the wait tool, which async tools require for `"running"` results and the late results that follow them.

```json
{ "type": "tool_result", "tool_use_id": "toolu_01", "status": "failed", "content": "The porch light is offline." }
```

`failed` means the same as `is_error: true`. Batch processing is the exception: there, a `tool_result` block can't include `status` with any value, so code that also prepares batch requests must omit the field.